`CLAUDE.md`, the contributor guide for the anthropic-sdk-typescript repository, points out that much of the hand-written logic exists more than once, for example once for each way to send the same request. It therefore says that a fix to one copy goes to the other copies in the same pull request. The guide prefers another approach where it applies: sharing the logic through an internal helper beats keeping copies in step.